The Claude API's Get Invite endpoint can be called from a shell with curl to retrieve an organization invite:

```bash
curl https://api.anthropic.com/v1/organizations/invites/$INVITE_ID \
    -H 'anthropic-version: 2026-10-21' \
    -H "Authorization: Bearer $ANTHROPIC_API_KEY"
```

Here `$INVITE_ID` holds the ID of the invite and fills the `invite_id` path parameter. The `Authorization` header authenticates the request with a bearer token taken from `$ANTHROPIC_API_KEY`. The `anthropic-version` header is optional on this endpoint.